A junior developer named Aaliyah dreads vague review comments. A note that something "looks risky" leaves her guessing about what is wrong, when it happens and what to change. Her company is turning on automated reviews from Anthropic, and she wonders what the comments will be like.

The tool is Code Review, the Claude Code feature that reviews pull requests, which became generally available on October 15, 2026. According to Anthropic, this version finds more of the bugs that matter and reports them as clear, concise findings. A finding states three things in a few sentences: the problem, what triggers it, and the fix. Those match Aaliyah's three questions. By Anthropic's description, she can read a finding to learn what is broken, under which conditions it breaks, and what change resolves it.